**From a settled order to a student handout**

When the sequencing decisions for a course are done, what remains is a schedule that students can use, listing each week along with its matching chapters. The teacher does not have to transcribe it from the planning map by hand. In the same chat where the dependency graph was worked out, Claude drafts the revised week-by-week syllabus from the chosen order and delivers it as a document on request.